**Fork (Claude Code)**

A fork is a copy of the Claude Code conversation up to the current point, made so that the copy can take on separate work. It can run in one of two forms. As a subagent, the fork returns its result to your original conversation. Alternatively, the fork can run as a separate session.